The hiring-screener skill in Anthropic's Small Business plugin leaves two sensitive situations to the business owner. The first is the overqualified applicant. The skill says overqualification is not a rejection reason on its own but a conversation, and it tells Claude to flag the applicant for the owner instead of deciding. The second is an angry reply to a decline. Claude is to draft nothing automatically and to show the reply to the owner, who decides whether to respond at all.